**I'm new to this. We use the Claude API in Claude Desktop on 3P without handing out keys, so people log in through the browser. What does that login need from the network?**

That flow is **Sign in with Claude Console**, which Claude Desktop on third-party (3P) uses for the Claude API when there's no static key or credential helper. It opens the Claude Console sign-in and approval pages in each user's default browser. Allow `platform.claude.com`, `hcaptcha.com`, `*.hcaptcha.com`, and `challenges.cloudflare.com` on your perimeter firewall.

When people reach Claude Console through single sign-on, three more hosts are required: `api.workos.com`, `auth.workos.com`, and `sso.claude.com`. The in-app **Egress** list may not show these hosts, so add them yourself.